**Letter to a new on-call engineer: the host and the directory after a tunnel compromise**

You will be the one rebuilding our Docker Compose tunnel stack if our MCP tunnel in Claude Enterprise is ever compromised. By the time you reach the rebuild, the Owner has archived the old tunnel, and you have stopped the stack and deleted its stored credentials. Two questions decide what you do next.

The first question is about the machine. If the host could be compromised, rebuild or replace it before anything else in the new setup. The same holds for a cluster. Choosing files and following the Docker Compose setup both come later.

The second question is what the old tunnel's banner said, and it outranks any wish to keep files. If it said "This is a beta tunnel," start in a new directory, since the old `.env` can hold the old token or key. A Helm team in that position writes a new `values.yaml`, because chart 3 refuses the values and images of the research preview's chart 2.

With no such banner, you can keep `.env`. Wait until the Owner has created the new tunnel. Then, before you install, put its ID in `TUNNEL_ID` and its domain in `TUNNEL_DOMAIN`.

One part of the usual setup changes when you keep your files. Skip the commands under "Prepare the deployment directory," and run this in your directory in their place:

```bash
sudo install -d -m 0700 -o 65532 -g 65532 data
```

From there, follow the Docker Compose setup for the new tunnel.